**Worked Example: An Estate & Tax Brief with Wealth.com Disconnected**

Suppose an advisor runs the `estate-and-tax-brief` skill from Anthropic's Claude for Financial Advisors plugin for the Vasquez household. Wealthbox is connected as the CRM, and Wealth.com, the estate platform, is not. The skill's instructions play out in this order.

**At dispatch.** The tax look-back read is time-bounded, so its extractor subagent receives a window along with the schema. This advisor named no year, so the window is the household's most recent filed tax year, used for the tax constants too. A year named by the advisor would have replaced it.

**During the CRM read.** The query seeks recent meeting notes and open items on trust funding, titling and beneficiary designations. It runs against each spouse's contact and against the household record, which in Wealthbox is a contact with its own id that accepts the same list calls. Skipping the household record would silently drop the estate items routinely linked there.

**When the results return.** The estate-plan read and the tax read both come back `NOT CONNECTED`. Claude says so and offers to connect Wealth.com. Alternatively, the advisor can paste or upload a trust/estate summary (a trust schedule of assets, an attorney letter or their own notes) and a prior-year return or tax summary.

**At writing.** Claude does not wait for an answer. The brief opens with the CRM recap, showing what has or hasn't changed ahead of the current comparison. The missing parts read "— pending estate documents" and "— pending tax documents," with no guesses or estimates, and later uploads are folded in.

**A variation.** Had Wealthbox been the missing system, Claude would offer to connect it, or ask for a manual summary, only after writing the file. The skill calls a question with no brief behind it a stall, and notes that in a single exchange the advisor may never see a file.